To query every connected company tool in one step, and to filter that query when needed, a user of the Enterprise Search plugin in the Claude marketplace runs a single command. Its listing mentions filters like `from:`, `in:`, `after:` and `type:`, presenting them as examples of what is supported. The command that searches all sources at once and accepts these filters is:

```
/search
```